Code cleanliness, compliance and data each get a Verify-side reviewer in the Abo Fles plugin from the Claude marketplace, with verdicts of PASS or FAIL backed by evidence. Pipelines, metrics, joins, double counting, backfills, freshness and data contracts fall to `abofles-data`, tagged Data. PII exposure, consent, retention and deletion, audit trail and regulatory text go to `abofles-compliance`, tagged Compliance. Naming, duplication, dead code, function size and module boundaries, with no behaviour changes, belong to `abofles-cleancoder`, tagged Clean.